**Some rows in our spend limits export have null for name and email. I've been flagging those as deleted employees. Safe assumption?**

No, use the `deleted` flag for that. In the Claude API's List Effective Spend Limits endpoint (`GET /v1/organizations/spend_limits/effective`, beta, Claude Enterprise organizations only), a user actor's `name` and `email_address` are null in two situations: the underlying account has been deleted, or it is merely unavailable. Only a deleted account has `deleted` set to true.

Your code should also allow for a second kind of `actor`. Besides a user within the organization, the schema permits a scoped Admin API key acting on the organization's behalf. That variant has `type` set to `scoped_api_key_actor` and is identified by `scoped_api_key_id`, so check `type` before reading user fields.